Three skills make up the "What's included" list of one Claude marketplace plugin for AI applications: one for evaluation and two for tracing. Evaluation is handled by `deepeval`. Of the two tracing skills, `deepeval-otel` works with raw OpenTelemetry traces, while `deepeval-tracing` uses DeepEval's native tracing. The plugin that bundles all three is called DeepEval, and its listing sits at claude.com/marketplace/plugins/deepeval.